Amara, a product manager at a recruiting firm, has two requests for her engineers: log when a candidate joins a Zoom interview, and show a live transcript of the conversation. She assumes one real-time Zoom feature handles both.

The `setup-zoom-websockets` skill in the partner-built Zoom plugin for Claude warns against that mix-up and separates two technologies. Zoom WebSockets deliver event notifications. Their data is meeting events and user events, such as `meeting.participant_joined` or `user.created`, and their use is reacting to things that happen in Zoom. RTMS, short for Realtime Media Streams, delivers media streams: audio, video and transcripts, used for AI/ML and live transcription.

By that split, Amara's join log is a WebSockets job, while her live transcript needs RTMS. In the plugin, `setup-zoom-websockets` covers the first and the `rtms` skill covers the second.